The two lower levels in the `ip-clause-review` skill's severity scale are 🟡 Medium and 🟢 Low. Medium means push in the first round but accept the clause if it's the last open item; examples are cosmetic but imprecise language and survival periods shorter than standard. Low means note the point and don't spend capital on it, as with a stylistic deviation that doesn't change the IP allocation. The skill is part of the `ip-legal` plugin in Anthropic's claude-for-legal repository.